Mei Tanaka builds internal platforms at a logistics firm. Her team already runs an LLM gateway, plans to serve per-user Claude Desktop settings from the same host, and wants staff to log in a single time for both.

Claude Desktop's device-code bootstrap mode fits. A bootstrap server is an HTTPS endpoint that returns each user's configuration, and in this mode it also acts as the authorization server. Mei sets only `bootstrapUrl` in MDM. The app finds her authorization endpoints through RFC 8414 discovery and runs an RFC 8628 device-code grant.

The bearer token is reused for inference under two conditions: `inferenceGatewayBaseUrl` shares the origin of `bootstrapUrl`, and `inferenceCredentialKind` is `interactive`. With `bootstrapUrl` at `https://llm-gateway.example.corp/user/bootstrap`, her response could include:

```json
{
  "inferenceProvider": "gateway",
  "inferenceGatewayBaseUrl": "https://llm-gateway.example.corp",
  "inferenceCredentialKind": "interactive"
}
```

Each user then signs in once for configuration and inference.